An organization that manages its Claude Tag channels through the Claude API has five things it can do. It can set a Slack channel up with a POST to `/v1/organizations/claude_tag/slack_channels` and list channels with a GET to that same path. For a single channel it uses `/v1/organizations/claude_tag/slack_channels/{id}`, where GET reads the channel, POST changes its settings and DELETE removes it. These operations, named Set Up, List, Get, Update and Remove, make up the Slack Channels group of beta organization endpoints.